**Q: What's Spark in Common Room, and what does it tell me about a contact?**

Spark is Common Room research on a person, and the contact-research skill in the Common Room plugin reads it through the `sparkSummary` Contact property when it is available. It supplies professional background, influence signals and a persona. The persona is one of five: Champion, Economic Buyer, Technical Evaluator, End User or Gatekeeper. If you ask how a person's engagement has changed over time, the skill has Claude request `recentSparkSummaries` as well as `sparkSummary`.